A food-truck operator wants `claude-sonnet-5-5` to check which street festivals still have vendor spots. Most listings are public, but one organizer shows availability only after sign-in. The developer's shortcut is to copy over the operator's own browser profile, saved passwords and all.

With the Claude API's browser use tool, the browser should run on a fresh profile that holds no credentials. Any page may contain a prompt injection, text written to manipulate Claude, and `claude-sonnet-5-5`, like other supported models, sometimes follows such text. Isolating Claude from sensitive data and actions limits what an injection can reach.

The public listings need no login at all. For the organizer whose site can't be used without a session, the developer creates a dedicated low-privilege account for the task. Human confirmation still applies to account-changing actions, even on that limited account.